How should a prompt tell Claude what to do with a question that the supplied report can't answer? It can name two triggers, doubt about some aspect and missing information in the report, and then spell out the words to use in those cases, such as "I don't have enough information to confidently assess this." Supplying that exact fallback phrase is one way of allowing Claude to say "I don't know," a basic strategy against hallucinations, which are factually wrong or context-contradicting statements. Critical conclusions should still be verified.